Release notes for a mobile app mention versions as "v3.12", "version 3.12.1" or "the 3.12 build". A changelog tool needs digits and dots only, and its developer currently trims the text by hand after Claude replies.

A `pattern` in structured outputs, the Claude API feature for schema-shaped replies, states the format directly:

```json
{ "type": "string", "pattern": "^\\d+\\.\\d+(\\.\\d+)?$" }
```

This uses only supported features. The full set includes full matching with `^...$` as well as partial matching; the quantifiers `*`, `+`, `?` and simple `{n,m}` cases; the character classes `[]`, `.`, `\d`, `\w` and `\s`; and groups written `(...)`. Simple expressions like this one work well. Complex ones might result in 400 errors, so the developer should resist encoding every pre-release suffix into one long regex. Claude 5.5 and earlier models differ in some rules and limits.